`CMA_SANDBOX_WORKSPACE_KEEP`, set in `.env`, reduces the time that each session's `/workspace` occupies disk in a Docker Compose deployment of self-hosted Claude Managed Agents. After an upgrade from 0.16.0 or earlier, a workspace usually stays for 7 idle days, so leave disk space for it. A value such as `3d` shortens the period:

```
CMA_SANDBOX_WORKSPACE_KEEP=3d
```